A crossword publisher's OAuth app still shows the status **Testing**, and the Claude sign-in button on its login page is hidden behind a tester cookie. The developer wants to ask Anthropic to enable **Continue with Claude** for the connector.

Some preparation comes first. For sign-up from your connector (Signing in with Claude beta), the review is usually requested when the app is **Active**, **Who can link** reads **Any Claude user**, and no other review is open. An earlier connector request counts as an open review. A **Testing** app gets there by being published for review, and an app limited to its own organization has to be opened to other people.

He also drops the cookie check so that everyone sees the button, because people who sign up through the dialog box need it to sign in again.